The Java, PHP, C# and Go SDKs each spell the project-matching fields their own way. These fields link a row of a Usage and Cost Analytics API project report (beta, Claude Enterprise) to a name from the Claude Enterprise Analytics API.

| Field | Java | PHP | C# and Go |
| --- | --- | --- | --- |
| `claude_project_id` | `claudeProjectId` | `claudeProjectID` | `ClaudeProjectID` |
| `project_id` | `projectId` | `projectID` | `ProjectID` |
| `project_name` | `projectName` | `projectName` | `ProjectName` |

Java and PHP agree only on `projectName`, and C# and Go agree on all three.